**What may change between a refused request and its fallback credit retry**

Fallback credit, a Claude Platform beta enabled with `fallback-credit-2026-07-01` on models including claude-mythos-5-2 and claude-opus-5, attaches a token to some refusals. A retry on a permitted fallback model redeems it for a cache credit. The API compares that retry with the refused request, so the starting rule is to reproduce the original. A differing field, message or beta produces this error:

```text
fallback_credit_token: request body (including render-shaping fields such as tool_choice/thinking) does not match the original refused request
```

The remedy is to restore whatever changed or to retry without the token. The same text appears when the retry appends the refusal's partial response and that response doesn't match or isn't accepted. Then the request is resent without the assistant message, with the token still attached.

Some errors ask for a specific departure from the original. One is a removal. A fallback model may not accept settings that the refused request used, and the API names them in `fallback_credit_token: {fields} must be omitted from the retry to redeem the token`. Deleting those fields and resending with the same token is the fix.

Another is an addition. If server tools ran before the refusal, the API replies `fallback_credit_token: this token must be redeemed by continuing the partial response (append the assistant content from the refusal)`, and the retry has to append that assistant content.

One parameter never belongs beside a token. A retry that sets `fallbacks` is rejected with ``fallback_credit_token: cannot be combined with `fallbacks` ``, and removing `fallbacks` resolves it.